An IT volunteer has been asked by the church board to summarize, in one slide, what Claude could reach if staff linked it to their ministry data. He needs a count and a simple way to sort the items. The Planning Center listing in the Claude marketplace names 24 tools, and their names sort into two families by prefix. Five begin with `groups_`, such as `groups_events` and `groups_memberships`. Nineteen begin with `people_`, such as `people_search` and `people_households`. His slide can therefore show two columns, one of five and one of nineteen, adding up to 24. He can also add the condition that Planning Center's listing states: each user connects with their own account, so Claude only sees what their Planning Center permissions allow.